**Cutting off a browser that is missing from the Trusted devices list**

Sometimes a browser can reach Claude Code Remote Control sessions under Trusted Devices even though no enrollment email arrived and the **Trusted devices** list doesn't show it. This can happen with a device-bound sign-in, where a browser such as Chrome uses Device Bound Session Credentials (DBSC) and enrolls in the background for that sign-in. To stop that browser's access, the member opens account settings at claude.ai/settings/account and logs the browser out from the list named **Where you're logged in**.